Some clients of a shipping-container tracking assistant bring their own bucket and encryption key, while others use ones that the vendor holds. The developer expected separate fields for "theirs" and "ours" when building the client detail view.

Enterprise Frontier Safeguards (EFS) on Claude Platform uses one feature per resource, covering either holder. Both are in `programs.efs.features` on the customer's user profile:

- `cmek` lets the customer's traffic use an encryption key that the platform or the customer holds.
- `storage` lets the customer's traffic use a bucket that the platform or the customer holds.

```json
"cmek": { "status": "active" },
"storage": { "status": "active" }
```

Each `status` is `active` or `inactive`. The detail view gets both values by calling `GET /v1/user_profiles/{id}` for that client.